**Where to read a file's name, type, size and creation time on the Claude API**

The name a file was uploaded under sits in `filename` (between 1 and 500 characters), its MIME type in `mime_type` (between 1 and 255 characters), its byte count in `size_bytes` (0 or more) and its creation time in `created_at`, an RFC 3339 datetime. Together with `id`, a `type` fixed at `"file"`, and the optional `downloadable` and `expires_at`, these fields form the FileMetadata object. The Claude API's List Files endpoint (`GET /v1/files`) returns one for each file:

```json
{
  "id": "file_011CNha8iCJcU1wXNR6q4V8w",
  "created_at": "2025-04-15T18:37:24.100435Z",
  "filename": "document.pdf",
  "mime_type": "application/pdf",
  "size_bytes": 102400,
  "type": "file",
  "downloadable": false,
  "expires_at": "2025-05-15T18:37:24.100435Z"
}
```